SECURITY.md is the security policy of the anthropics/claude-code-action repository, the home of Claude Code Action for GitHub pull requests and issues. It explains that Anthropic's security program is managed on HackerOne. The policy asks that any validated vulnerability in the action's functionality be reported through the HackerOne submission form, which it links at https://hackerone.com/4f1f16ba-10d3-4d09-9ecc-c721aad90f24/embedded_submissions/new.